**`HeaderMismatch` (`-32001`)**

`HeaderMismatch` is the JSON-RPC error, code `-32001`, defined by SEP-2243, the Model Context Protocol (MCP) proposal created 2026-02-04 for the Streamable HTTP transport. An MCP server MUST return it when rejecting a request because the HTTP headers do not match the corresponding values in the request body, or because required headers are missing or malformed. The number falls inside the range that JSON-RPC reserves for implementation-defined server errors, `-32000` to `-32099`. SEP-2243 is Final and preserved as history; the current specification has the authoritative requirements.